A two-person team runs a recipe-planning website. For months they have been pasting customer questions into claude.ai by hand and copying the answers back into their site, and they now want their own server to do this automatically with models of the same kind.

Claude Platform is built for this. It provides programmatic access to the same Claude models that claude.ai and Claude Code use, so their backend code can call those models itself. There are two ways in. The Messages API gives direct access to Claude models, with the team's code in charge of any agent loop. Claude Managed Agents is a prebuilt agent harness in which the loop, tools and sandbox are run for them. Answering one recipe question at a time is a single-turn job, which is what the Messages API is best for.